**Case review by: confirming an EFS save**

**Case review by** appears in a workspace's side panel on the Claude Console's Workspaces page. It shows whether saving a workspace with a customer-owned bucket for Enterprise Frontier Safeguards (EFS, in beta) worked. Saving turns Anthropic Human Review off, which can take up to 2 hours, and the field should read **My organization**. If it shows something else, open the workspace on the Data retention page and click **Save** again, even with nothing changed. Should that be impossible or not help, contact your Anthropic account team before sending real traffic.